Arjun uses Claude Code on the Anthropic API and opens the model picker to try Fable. The entry is there, but it is greyed out, and he cannot tell whether his install is broken or someone has switched the model off.

A change in Claude Code 2.1.277 (September 18, 2026) settles the question. That release made Fable always appear in `/model` on the Anthropic API, and greyed it out only when the organization's settings disable it. A grey Fable entry therefore points to his organization's settings, and Arjun's next step is to ask whoever manages them. Reinstalling is the wrong fix.

The change was reported for the Anthropic API. A colleague on that API who types `/model` and finds no Fable entry at all should check `claude --version` for a release older than 2.1.277.